Before filing a ticket with the identity team, a Microsoft 365 engineer at a logistics firm wants to know whether her planned Claude Office add-in setup needs anything from them at all. The claude-for-msft-365-install plugin answers by manifest key. A company needs its own Entra (Azure AD) app registration when the add-in manifest sets any of these four:

- `graph_client_id` (Outlook): Microsoft Graph permissions are consented against the company's app, not Anthropic's.
- `entra_scope`: the access token must be audienced to the company's own API resource.
- `gateway_auth_source=entra`: the company's gateway, or a Foundry resource, validates a token audienced to that resource.
- `graph_cloud` set to anything other than `global`: Anthropic's app exists only in the commercial cloud.

She compares her draft manifest with the list, and a single match means that the registration is required.